**Q: Anthropic's sample async tool loop printed `Claude stopped early: max_tokens` and quit before giving me the test report. Did I copy something wrong?**

Probably not. A stop reason is the Claude Messages API's label for why a response ended, and `max_tokens` is one of the stop reasons that ends an async tool loop early. An async tool loop is the code that runs slow tools in the background and sends their results later. For the sample program, raise `max_tokens` in the loop and run it again.

Your own application should handle this stop reason too, because background work may still be running. The sample's cleanup adds any unsent final results to `messages`, stops each running call's work, and ends each call with a `failed` result. That cleanup sends no request.